**Q: I'm new to the Anthropic Terraform provider and noticed something called `anthropic_federation_issuer`. What does it represent?**

It is a data source that represents an external OIDC (OpenID Connect) identity provider registered with your Anthropic organization. Each record describes an identity provider, or IdP, that the organization trusts for the RFC 7523 jwt-bearer grant, the exchange in which a caller presents a signed JSON Web Token (JWT) as its assertion.

The data source ships in the provider whose source address is `anthropics/anthropic`, the only official address for it. That provider is in public beta, and Anthropic warns that continued development may bring breaking changes that require updates to your configuration.